**Q: Total beginner here. Before anything else I need to get my datasets into DataRobot and check that they're okay. Is there a Claude plugin skill for that part?**

Yes, look at `datarobot-data-preparation`, one of the skills in the DataRobot Agent Skills plugin on the Claude marketplace. It provides tools and guidance in four areas: data upload, dataset management, data validation, and preparing data for DataRobot projects. The listing states when it applies: "Use when uploading datasets, managing data, or validating data for DataRobot." Getting your datasets in corresponds to data upload, and checking them corresponds to data validation, so both of your first steps are covered by this one skill.